**Finding out why a Cowork tool call failed**

Claude Cowork's OpenTelemetry stream (Team and Enterprise plans) shows which tool Claude called, whether the call succeeded, and how long it ran, for every tool and MCP call in a session. The failing tool's error message and the parameters passed to it are extra, and so are the MCP server and tool names found among an MCP tool's parameters. That deeper information arrives only when tool details are part of content capture, configured through the `otlpContentCapture` device policy.